A public Zoom app learns that a user has removed it through a webhook sent to its Deauthorization Notification Endpoint URL. Private and dev apps are not notified this way, because deauthorization webhooks go to public apps alone, according to the zoom-oauth skill of the Zoom plugin in anthropics/knowledge-work-plugins. The event that Zoom names in this webhook is `app_deauthorized`.